# Briefing: Upgrading the Zoom Video SDK for Linux

**Main warning.** The video-sdk/linux skill in the partner-built Zoom plugin for Claude (anthropics/knowledge-work-plugins) treats `IZoomVideoSDKDelegate`, the event-callback interface, as sensitive to the SDK version. New callbacks get added, old ones may disappear, and signatures may change. Its rule is to check `zoom_video_sdk_delegate_interface.h` on every upgrade.

**Changes the skill records for SDK 2.4.12.** These are examples from that release and must always be verified against the current SDK headers.

| Earlier form | SDK 2.4.12 |
|---|---|
| `onSessionLeave()` | `onSessionLeave(ZoomVideoSDKSessionLeaveReason reason)`; both exist |
| `onUserShareStatusChanged(...)` with `ZoomVideoSDKShareStatus, ZoomVideoSDKShareType` | Takes `IZoomVideoSDKShareAction*` instead |
| `message->getSenderUser()` | `message->getSendUser()` |
| `info->getSpeaker()` | `info->getSpeakerName()`, returning `const zchar_t*` directly |
| `sender->send()` | `sender->Send()`, with a capital S |
| `user->getVideoStatus()` | `user->GetVideoPipe()->getVideoStatus()` |

**Headers to recheck.** `zoom_video_sdk_def.h` contains only forward declarations of classes, and those declarations may themselves change between versions. The skill therefore advises verifying which headers hold the full definitions. Its own mapping places `IZoomVideoSDKUser` in `helpers/zoom_video_sdk_user_helper_interface.h`, the virtual audio classes in `helpers/zoom_video_sdk_audio_send_rawdata_interface.h`, the video source and sender in `helpers/zoom_video_sdk_video_source_helper_interface.h`, and `IZoomVideoSDKChatMessage` in `zoom_video_sdk_chat_message_interface.h`.

**Actions for the upgrade.** Compare your delegate's overrides with the new delegate header, search your code for the four renamed methods in the table, and confirm that each included header still defines the class you need from it.